If Claude attempts Dynamic Client Registration against an authorization server that already advertises `"client_id_metadata_document_supported": true`, check `token_endpoint_auth_methods_supported` in the same metadata. That list also has to include `"none"`, since Claude authenticates at the token endpoint as a public client in this mode. One value alone normally isn't enough, and registration is the fallback. With both values advertised for the connector's authorization server, Claude normally identifies itself with a Client ID Metadata Document (CIMD).